**What to install before running sub-question queries with Claude in LlamaIndex**

A Python notebook that decomposes queries across several documents with LlamaIndex, calls Claude for answers and embeds text with a Hugging Face model starts with three installs in the Claude Cookbook's example. Run `%pip install llama-index` first, then `%pip install llama-index-llms-anthropic`, and finally `%pip install llama-index-embeddings-huggingface`. This is the full installation step of the recipe named SubQuestionQueryEngine, published on March 1, 2024, which goes on to set Claude Opus 5.5 as its LLM.